**Replay protection inside `requestState`**

`requestState` is the opaque string an MCP client echoes back on a Multi Round-Trip Requests retry (2026-07-28 specification). To prevent replay, servers SHOULD place three items in its integrity-protected payload and verify each on receipt:

- the authenticated principal, rejecting state presented by a different principal
- a short expiry (TTL), rejecting state after it lapses
- an identifier for the originating request, such as the method name and a digest of its salient parameters, rejecting state on a request that does not match

These checks bound the replay window and block cross-user and cross-request reuse. They do not guarantee single use.